Most staff at Ravi's engineering consultancy connect Claude Desktop to Microsoft 365 through the operating system's own sign-in. On a few machines a browser window opens instead. Ravi manages the third-party (3P) deployment and wants one sign-in path on every device.

Claude Desktop v1.49585.0 (2026-09-08) added a `required` option to `microsoftAuthBroker`. With it, Microsoft 365 sign-in fails when the OS sign-in broker is unavailable instead of falling back to the browser, so the refresh token always stays held by the broker. The option also removes the token cache that an earlier browser sign-in left on disk. Timing matters: earlier versions treat `required` as `disabled`, which means browser sign-in only, the opposite of what Ravi wants. He should set `required` only once every device is on v1.49585.0 or later.